**Agent view in Claude Code (`claude agents`)**

Agent view arrived in Claude Code 2.1.139, released May 11, 2026, with the label Research Preview. It gathered every Claude Code session into one list, covering sessions that were still running, sessions blocked while waiting on you, and sessions that had finished. The command to open it was:

```
claude agents
```

Running `claude --version` shows which release is installed, which tells you whether your copy is 2.1.139 or later.